# How to Give a Claude Code Slash Command Files and Live Context

These steps follow the command-development skill of Anthropic's plugin-dev plugin. A slash command is a Markdown prompt file that Claude executes when a user types its name in Claude Code.

**1. Let the user choose the file.** The `@` syntax includes a file's contents in the command. Joined to the positional placeholder `$1`, which holds the first argument, it loads whichever path is typed:

```markdown
---
description: Review specific file
argument-hint: [file-path]
---

Review @$1 for:

- Code quality
- Best practices
- Potential bugs
```

Running `/review-file src/api/users.ts` makes Claude read `src/api/users.ts` before it processes the command.

**2. Name known files directly.** A file that is known in advance needs no argument, and one prompt can hold several references:

```markdown
Compare @src/old-version.js with @src/new-version.js
```

```markdown
Review @package.json and @tsconfig.json for consistency
```

**3. Write the paths carefully.** The skill advises clear, explicit paths that are relative to the project. It also says to check existence and handle a missing file gracefully, and to consider the Glob tool when the target is a file pattern.

**4. Gather changing state with bash.** A command can execute bash commands inline to collect context dynamically before Claude processes the prompt. This suits git status, environment variables, repository or project state, and context-aware workflows. For the exact syntax and multiple working examples, the skill points to the part on bash execution in its `references/plugin-features-reference.md`.